**State file errors in `axt-verify`: reading versus writing**

The state file, passed to `axt-verify` with `--state`, carries progress between checks of the Access Transparency transparency log (beta). Trouble with it maps to two exit statuses. A file that cannot be read, or that belongs to another origin (the log's fixed identifier for an organization), gives `2`. The same status covers a missing or malformed flag and an absent `ANTHROPIC_COMPLIANCE_ACCESS_KEY`. A state file that cannot be written gives `3`, as does an unwritable `--save` file.